A mathematics lecturer has access to a strong model and asks where its extra ability does the most good when checking a proof: in a broad instruction to doubt everything, or in something narrower. The math-olympiad skill, a Claude Code plugin in the anthropics/claude-plugins-official repository, takes a position on this for Opus.

Its `model_tier_defaults.md` gives Opus 12 dedicated pattern passes, one verifier for each targeted check in `verifier_patterns.md`. The rationale is that Opus can execute the deep patterns that need real mathematical judgment, and it names two: #19 (base-vs-derived) and #22 (mean-first). The file says these dedicated passes are where the model's capability is best spent, and describes the gain as the difference between "be skeptical" and "check THIS specific thing." The lecturer's answer, then, is the narrower option.